**Q: Choosing between Go and Rust for a new service that calls Claude. How do Anthropic's two SDKs compare?**

The biggest difference is status: the Rust SDK is in beta and the Go SDK is not. Anthropic's Go SDK lives at this package path, including the `/v2` suffix:

```
github.com/anthropics/anthropic-sdk-go/v2
```

Its latest version is `2.27.0`, and it uses functional options and context-based cancellation. The Rust SDK is the `anthropic` crate on crates.io, with latest version `0.5.0`. It is an async client with typed requests and typed errors. Each one is a general-purpose Messages API client, so your decision comes down to which language style you prefer and whether a beta SDK is acceptable for this service.